Keeping arithmetic apart from data retrieval is the job of one stage in building a company tear sheet from S&P Capital IQ data. Once every query has finished and its results are saved to intermediate files, Claude reloads all of those files and works out margins, growth rates and other derived figures together, without sending further MCP queries. This calculation-only pass is Step 3b of the tear-sheet skill, found in the partner-built S&P Global plugin in the anthropics/financial-services repository on GitHub.